# Decision Guide: Charting Data with Claude and Choosing What to Take Away

**Does this workflow fit?** It fits if you have a CSV and want to learn what is in it before committing to a reading. After you upload the file in the Claude app, Claude can build a clickable correlation matrix inline. That is a grid covering every pair of variables, with flags on the patterns worth a second look. Any data you are about to write about qualifies. Results before a report and exported analytics before a status doc are two examples, and in each case you ask Claude to chart the data and flag what surprises it.

**Which output do you need afterward?**

| Need | What to do |
|---|---|
| A picture for slides | Hover over the visual and copy it as an image |
| Something interactive for collaborators | Hover over the visual and choose Save as Artifact |
| Text for a report | Ask Claude to write the paragraph from what the chart showed |

The first two choices come from the same hover options on the inline visual. The deciding question is whether you are filling a slide or sharing something that other people can interact with.

The third choice is a follow-up prompt in the conversation. Adding "Flag where I should hedge" has Claude mark the spots that call for cautious wording. The paragraph is a draft for you to edit, and it is the piece a researcher would bring to a committee.

**Before you export anything,** check the flagged patterns with follow-up questions. A striking cell may be real, a confound or a quirk of the sample, and you decide which findings hold up.